Sam is writing a script that turns his company's Claude activity rows into a readable digest. It fails on some rows when it prints the name of the thing that was changed, because the value is empty.

In Claude Enterprise audit logs, the thing affected by an event is called the entity, and the `entity_info` column describes it with four fields:

- `type` (`AuditEntityType`): the type of entity, such as `account` or `file`.
- `uuid` (`str`): the UUID for the entity.
- `name` (`str | None`): the entity's name, when available.
- `metadata` (`dict[str, Any] | None`): related metadata, when available.

Since `name` and `metadata` can be None, Sam's script should fall back to `type` and `uuid`. It should also handle rows with no entity, as `entity_info` applies only if relevant.